HIPAA readiness can't be switched off once it's enabled on Claude Models on Google Cloud (Anthropic managed), not even by an administrator. It covers the entire organization, and having it in a different Anthropic organization doesn't carry it over. Check the feature eligibility table and what HIPAA readiness does not cover before you enable it. The HIPAA Implementation Guide at https://trust.anthropic.com/resources gives the requirements, the covered features, and what to confirm with your Anthropic account representative.